**Steering the summary, and summarizing a second time**

*Two quick ones on compaction on demand. The default summary omitted order numbers my agent needed later. And my history already begins with a summary but is getting long again.*

Both cases are covered in this beta Claude API feature. For the first, write your own summarization prompt, which is the option for when the default summary drops something a later turn needs. Your prompt replaces the default one and is not added to it, so describe everything the summary should contain, not only the order numbers. For the second, compact again: a conversation that already starts with a compaction block, the block holding the earlier summary, can go through compaction another time once it grows long.